The internal-investigation skill in the employment-legal plugin of Anthropic's claude-for-legal repository is not something a user invokes directly. Its frontmatter, the metadata block at the top of its SKILL.md file, includes these lines:

```yaml
name: internal-investigation
user-invocable: false
```

Five commands load the skill instead: /investigation-open, /investigation-add, /investigation-query, /investigation-memo and /investigation-summary.